A research assistant named Tomas heard that Claude can work through a task without stopping for permission, but he finds no such choice in his app. His IT colleague Hana checks the managed configuration for Claude Desktop on 3P and sees why: nobody has enabled it.

The mode Tomas wants is **Skip all approvals**, available in Claude Desktop 20.3155.0 or later. It is off until an administrator sets this key:

```json
{
  "skipApprovalsEnabled": true
}
```

Once Hana does that, Tomas can choose the mode for tasks and scheduled tasks in the Claude tab. It won't appear everywhere. Chats and project chats can't use the mode, and Code sessions don't follow `skipApprovalsEnabled`. Hana also tells him that no safety classifier reviews Claude's actions in this mode, which can put the organization's data at risk.